A support lead asks Claude in a Slack channel to read the status feed of a ticketing vendor, and the request is blocked. The same address opens fine from his laptop.

Claude Tag, Claude working in Slack on Team and Enterprise plans, sends outside requests from an Anthropic-hosted environment through Agent Proxy, its network boundary. Agent Proxy blocks any request that matches no connection rule, no domain entry and no environment setting, and nothing covered this vendor's host.

An Owner, or a Claude Tag admin on Enterprise, can open the channel's access bundle and use `Add`. A connection suits a service that needs a credential. A domain entry lets the host through with no credential; it takes a port when the service isn't on 443 and allows only read requests until its methods are changed. Only HTTP and HTTPS cross Agent Proxy, so other protocols stay blocked.